**Q: I'm new to all this, and "model-controlled" still feels abstract to me. Could someone give a concrete case of how an MCP tool gets chosen? Does the user have to name the tool?**

The user doesn't have to pick the tool. Suppose a JavaScript execution tool is available and someone asks Claude to calculate the square root of 3 using JavaScript. Claude recognizes that it needs to execute code, selects the JavaScript execution tool on its own, and uses it to provide the answer.

In that example, neither the application nor the user prompted Claude to select that tool. The person asked for a result, and the choice of tool was entirely Claude's. This is the meaning of "model-controlled" for tools in the Model Context Protocol (MCP): the model decides when the function is called.